**An `Optional` check or a null check: spotting a failed Claude stream in Java**

Whether you test an `Optional` or compare with `null` depends on the style chosen for an async stream in the Anthropic Java SDK. With futures, the error arrives as the second argument of a `whenComplete` callback and is non-null on failure; that future comes from `onCompleteFuture()`, chained after `subscribe()`.

```java
client.async().messages().createStreaming(params)
    .subscribe(chunk -> System.out.println(chunk))
    .onCompleteFuture()
    .whenComplete((unused, error) -> {
        if (error != null) {
            throw new RuntimeException(error);
        }
    });
```

With a handler object, the error is wrapped and `error.isPresent()` is the check. That style overrides `onComplete(Optional<Throwable> error)` in an `AsyncStreamResponse.Handler`.